Getting events into a Claude Managed Agents session hosted on Amazon Bedrock takes a regional URL that contains the session ID, plus a few headers. In the documented curl example, the host is `bedrock.$AWS_REGION.amazonaws.com` and the path is `/anthropic/v1/sessions/$SESSION_ID/events`. Besides its AWS authentication options, that example passes these header lines:

```bash
-H 'Content-Type: application/json' \
-H 'anthropic-version: 2026-10-21' \
-H 'anthropic-beta: managed-agents-2026-04-01' \
```

The call is a POST to the beta endpoint named Send Events.